**Batching Claude requests on AWS, Google Cloud or Microsoft Foundry**

Which batch option a cloud customer has depends on the exact offering. On AWS, Claude Platform on AWS supports Anthropic's batch feature while Amazon Bedrock does not. On Google Cloud, Claude Models on Google Cloud supports it in the Anthropic managed form but not in the Google managed form. Microsoft Foundry lacks it. Both Amazon Bedrock and Google Cloud have a separate batch mechanism of their own. The Anthropic feature, which also runs on the Claude API, is the Message Batches API.